`api/occupancy.py` in the ACME Travel example of anthropics/commerce-agents registers `present_occupancy_calendar`, which presents the occupancy calendar. The agent's part is limited: it names the stays and a date window. It does not supply the numbers, since every figure shown comes from `get_occupancy_calendar`.